# Worked example: connecting the Claude Office add-in to a Vertex pass-through gateway

Suppose an admin runs `/claude-for-msft-365-install:setup`, the wizard from Anthropic's claude-for-msft-365-install plugin. The company has a custom gateway in front of Google Vertex AI, and all staff share one gateway token.

The wizard asks about API format. The answer is almost always Anthropic's `/v1/messages`, the default for LiteLLM, Portkey and Kong, and then no format key is set. This gateway is the exception: it is a thin proxy that keeps Vertex's wire format, with requests ending in `:rawPredict`. The admin therefore sets `gateway_api_format` to `vertex` and points `gateway_url` at the pass-through path, which ends in `/vertex_ai/v1`. Had the proxy preserved Bedrock's `/model/{id}/invoke…` format, the value would have been `bedrock`, with a URL such as `https://litellm.acme.com/bedrock`.

Choosing `vertex` brings in two more keys. The add-in places the GCP project and region in the URL it constructs, so the admin captures `gcp_project_id` and `gcp_region`, using the typical region `us-east5`.

The admin is unsure which header the gateway expects, and so runs the wizard's smoke test with the default, `x-api-key: <token>`, which LiteLLM, Portkey and Kong accept without changes. The test returns a 401, and the gateway logs say "no Authorization header". That result means the gateway wants `Authorization: Bearer <token>`, as custom and enterprise gateways commonly do. The admin adds:

```
gateway_auth_header=authorization
```

Azure admin consent is skipped in this case. The add-in authenticates to a gateway with a token and not through Entra, so consent becomes necessary only if the admin opts into per-user config as well.